# Migration plan: from a Foundry API key to workload identity on Azure Kubernetes Service

**Scope.** A self-hosted Claude Managed Agents server on Azure Kubernetes Service (AKS) already calls Microsoft Foundry with an API key. This plan moves it to Microsoft Entra ID.

## What stays the same

```yaml
inference:
  provider: foundry
  foundry:
    resource: my-resource
  model_id_overrides:
    claude-opus-5-6: team-a-opus
```

The `resource` value is still the first part of the hostname, `my-resource.services.ai.azure.com`. The override stays too: the server sends the model ID as the Foundry deployment name, and this team's deployment is called `team-a-opus` rather than `claude-opus-5-6`.

## Choosing the identity

The credential choice is made in the server's environment, not in this block. With `ANTHROPIC_FOUNDRY_API_KEY` set, the server uses the key. With it unset, the server gets an Entra ID token for a service principal, an AKS workload identity, or a managed identity. A service principal is configured with `AZURE_TENANT_ID`, `AZURE_CLIENT_ID`, and `AZURE_CLIENT_SECRET`, but the Kubernetes server chart passes no Azure variables, so this plan uses workload identity.

## Steps

1. Give the identity an Azure role on the Foundry resource that allows calls to its model deployments.
2. Create a service account with Azure's workload identity annotation, which the chart's `values.yaml` names.
3. Set `server.serviceAccountName` to the name of that service account.
4. Set `server.azureWorkloadIdentity` to `true`, an extra requirement on AKS.
5. Remove `ANTHROPIC_FOUNDRY_API_KEY` from the `cma-server-upstream` Secret. If the server values file has `earlierNames: true`, the Secret goes by another name, so look that name up first.
6. Restart the servers and check the provider.

Step 5 is the one that flips the method, because the server keeps using the key for as long as the variable is set.